**Decision guide: when one Zoom scope covers two endpoints**

The file `skills/oauth/references/granular-scopes.md`, in the oauth skill of the partner-built Zoom plugin in Anthropic's knowledge-work-plugins GitHub repository, maps Zoom API endpoints to granular OAuth scopes, the permission strings each call needs. Within its Zoom Account part, which includes Dashboards, Data Requests and Information Barriers among other groups, three scopes in the Dashboards and Data Requests tables are each shared by a pair of endpoints.

**If the app reads Zoom Rooms issues,** one scope is enough for two calls. `dashboard:read:issues_zoomroom` is listed for Get issues of Zoom Rooms and for Get top 25 issues of Zoom Rooms.

**If it lists rooms,** use `dashboard:read:list_zoomrooms`, which serves List Zoom Rooms and also Get top 25 Zoom Rooms with issues. The two "top 25" endpoints therefore fall under different scopes: the one that ranks issues uses the issues scope, and the one that ranks rooms uses the list scope.

**If it needs room details,** add `dashboard:read:zoomroom` for Get Zoom Rooms details. All three room scopes end in `:admin` or `:master`.

**If it downloads data request files,** `data_request:read:download:admin` covers listing the downloadable files for an export data request as well as getting the download link for a data access request file.

**If it manages the requests themselves,** each action has its own scope: `data_request:write:request:admin` to create an export or deletion request, `data_request:delete:request:admin` to cancel a data deletion request, and `data_request:read:history:admin` to list request history. Data Requests scopes are listed with `:admin` only, so no `:master` option exists in the file for them.